A seller who wants to find opportunities with missing fields, stale dates or stage mismatches, without changing any record, can use a read-only audit in Anthropic's knowledge-work-plugins sales plugin. That audit is the `crm-hygiene-check` skill. The broader question of how healthy each stage is, judged by coverage, aging, conversion and at-risk deals, goes to a different skill in the same plugin, `pipeline-review`.